**Building the next-page marker by hand**

A developer forwarding records into a log search tool pages through Claude Platform's Compliance API. His loop takes the ID of the last object in each batch, turns it into the starting point of the next request, and quits when a batch looks short.

On endpoints that paginate with `after_id` and `before_id`, such as the Activity Feed and the chat endpoints, those values are cursors, and they should be treated as opaque strings. They should never be constructed from object IDs. A value that cannot be decoded returns HTTP 400 `invalid_request_error`.

The loop needs two changes. For the next request's cursor, it copies the `first_id` or `last_id` value that the previous page returned, without editing it. For the end condition, it reads `has_more` and stops once that field is `false`.